Real participant health information stayed out of the build of Wondr Health's AI coach because the team shaped the coach's behavior with synthetic data, outside Wondr's own systems. The approach had a second effect, revealing what modernization Wondr's environment would require before production. Production was the design target from the first day, rather than a prototype, for the Claude-powered coach known as Wonda.